**Q: I only have a one-line idea from an engineer so far. I figure invention-intake in the ip-legal plugin will still give me a rough screen from that?**

It is instructed not to. The `/ip-legal:invention-intake` skill in Anthropic's claude-for-legal repository tells Claude to wait for answers to its intake questions and not to proceed on a half-disclosure. Its reasoning is that a screen of "a new machine learning thing that helps users" is worse than no screen. The process is shorter if you have a formal invention disclosure form (IDF) from an IPMS or a template: Claude is to extract the intake fields from the form and ask only for what is missing.